**Interleaved thinking on Claude Sonnet 5.5**

Interleaved thinking means that the model can think again after it reads tool results, in addition to any thinking before its first tool request. Claude Sonnet 5.5 can do this with adaptive thinking (`thinking={"type": "adaptive"}`), and no beta header is needed. In a Claude Cookbook example, the follow-up response to the weather and news results contained two blocks: a new `thinking` block, then a `text` block with the final answer. The later thinking is possible rather than guaranteed, since adaptive thinking may skip thinking on easy requests at lower effort.